**Q: Is `server_timeout_minutes` a ceiling on the whole turn? I want a hard stop on what one resumed answer can cost.**

No, it covers a single request. With Resumable Messages (beta, header `resumption-2026-10-08`), a Claude turn can span many requests, and `server_timeout_minutes`, `max_tokens` and a server tool's `max_uses` each limit only one of them. A turn that is resumed five times gets those limits afresh on every request.

If your code resumes every pause, the hard stop has to be yours. Pick a limit for the turn, add up `usage` from each response as it arrives, and check the running total before you send the next resuming request. Once the total reaches your limit, stop resuming.